**The agent toolset in a returned Managed Agents agent**

Claude Managed Agents creates an agent through `POST /v1/agents`, a beta endpoint that requires `managed-agents-2026-04-01` in the `anthropic-beta` header. The response is an agent object, and its `tools` array can hold an entry of type `agent_toolset_20260401`. That entry describes its tools at two levels.

The first level is `configs`, an array of per-tool configuration objects. Eight tools can appear in it: `bash`, `edit`, `read`, `write`, `glob`, `grep`, `web_fetch` and `web_search`. All eight share a common core of four fields. The `type` and the `name` are both the tool's own name, so the grep entry has `type: "grep"` and `name: "grep"`, and the write entry has `type: "write"` and `name: "write"`. A boolean `enabled` sits beside them, along with a `permission_policy`, the permission policy for tool execution.

The second level is `default_config`, the resolved default configuration for agent tools. It is a smaller object with two fields, a boolean `enabled` and a `permission_policy`.

A `permission_policy` takes one of three types:

- `BetaManagedAgentsAlwaysAllowPolicy`
- `BetaManagedAgentsAlwaysAskPolicy`
- `BetaManagedAgentsAutoPolicy`

These three are not particular to the agent toolset. The per-tool entries of an MCP toolset (`type: "mcp_toolset"`) and custom tools (`type: "custom"`) draw on the same set, so one piece of code can read policies for every kind of tool in the `tools` array.